# Design Note: Asking for Booking Details with MCP Form-Mode Elicitation

**Context.** A travel server built on the Model Context Protocol (MCP), protocol version 2026-07-28, needs a final confirmation and a few preferences before it books. It could require all of this up front or fail when a value is absent. Elicitation offers a third option: the server pauses and asks the user for exactly what it needs.

**Choice of mode.** Elicitation has a form mode and a URL mode. Confirmation and preferences are structured data, so form mode applies. The client turns the request's schema into an input form and validates the response against it.

**Result shape.** The server replies to `tools/call` with this result:

```json
{
  "resultType": "input_required",
  "inputRequests": {
    "bookingConfirmation": {
      "method": "elicitation/create",
      "params": {
        "mode": "form",
        "message": "Please confirm your Barcelona vacation booking: flights June 15-22, beachfront hotel, total $3,000.",
        "requestedSchema": {
          "type": "object",
          "properties": {
            "confirmBooking": {
              "type": "boolean",
              "description": "Confirm the booking (Flights + Hotel = $3,000)"
            },
            "roomType": {
              "type": "string",
              "enum": ["sea view", "city view", "garden view"],
              "description": "Preferred room type at hotel"
            },
            "travelInsurance": {
              "type": "boolean",
              "default": false,
              "description": "Add travel insurance ($150)"
            }
          },
          "required": ["confirmBooking"]
        }
      }
    }
  },
  "requestState": "opaque-string-from-the-server"
}
```

**Schema decisions.** `requestedSchema` is an object schema. Yes-or-no questions are booleans, and a boolean can carry a `default`, as `travelInsurance` does with `false`. A fixed set of choices is a string with an `enum`. Each property here has a `description` explaining what it asks. Only `confirmBooking` appears in the `required` array, which makes it the one mandatory field.